Diego runs Claude Code on a desktop in his workshop and on a laptop in the house. He walks back and forth to check whether a session is stuck waiting for his answer. He also wants a say before the desktop session contacts the laptop session.

Two settings cover his situation. `inputNeededNotifEnabled` sends a push notification when Claude is waiting on the user, which saves the walk. `isolatePeerMachines` makes Claude Code ask the user before Claude messages one of their sessions on another machine.

Either key can go in any Claude Code settings file: the user file `~/.claude/settings.json`, the project file `.claude/settings.json`, the local file `.claude/settings.local.json`, or managed settings deployed by an organization. These are personal preferences for Diego, so he adds both to the user file on each computer.